Founders are busy and respond better to genuine, concise outreach, according to Anthropic's private equity sourcing instructions for Claude. Two rules follow from those reasons: a cold email runs 4-6 sentences at most, and it sounds professional but warm instead of overly formal. Generic templates are ruled out, and every draft should mention the company's specific product, recent news or market position. These rules are part of the deal-sourcing skill in the anthropics/financial-services repository.